To give Claude a tool mid-conversation that was not listed in `tools:`, the Anthropic Ruby SDK lets you place its definition inside the message list. Pass `betas: ["inline-tools-2026-09-15"]` to `client.beta.messages.create` and append a system message like this one, where `Calculator` is an `Anthropic::BaseTool` subclass:

```ruby
{role: :system, content: [{type: :tool_addition, tool: {type: :tool_definition, definition: Calculator.new}}]}
```

Anything valid as a `tools:` entry is valid as the `definition`. It is sent as the same tool definition, and `parsed` is filled in on its `tool_use` blocks in the same way. A tool runner executes only what is in `tools:`, so it will not call this one. The beta block type is `tool_addition`.